Rafael inherited a nightly job at an insurance broker that pulls open tickets into a spreadsheet. It now fails on its search step with an error saying that the resource is gone, although nobody touched the code.

The job calls an endpoint that Jira Cloud has removed. The Jira Cloud REST API reference in the `jira-api` skill of Anthropic's anthropics/claude-tag-plugins repository states that `GET/POST /rest/api/3/search` was removed and returns `410 Gone` (CHANGE-2046). The same applies to `/rest/api/3/search/id`.

Enhanced JQL search at `GET/POST /rest/api/3/search/jql` is the only supported issue search, JQL being Jira's query syntax for issues. Rafael has to migrate the job to it:

```
POST /rest/api/3/search/jql
{"jql":"...","fields":["summary"]}
```

He should pass `fields` explicitly, since it defaults to `id` only, and continue through results with `nextPageToken`.